**Async subagents (dynamic spawn)**

Async subagents, also called dynamic spawn, is the second pattern in the Claude Cookbook's async multi-agent orchestration recipe, written for the Anthropic Python SDK and `asyncio`. The lead agent has no preset team; it creates helpers at run time through three custom tools: `create_subagents`, `get_status` and `kill_subagents`. The lifecycle has four steps: spawn, check status, collect reports with `wait_for_message`, kill. The lead's tools combine `SUBAGENT_TOOLS` (those three) with `BASE_TOOLS` (`send_message` and `wait_for_message`), and each of the three is mapped to an async handler:

```python
tools=[*SUBAGENT_TOOLS, *BASE_TOOLS],
extra_dispatch={
    "create_subagents": _create,
    "get_status": _status,
    "kill_subagents": _kill,
},
```